**Every week I add another entry to the banned-commands set for our Claude shell agent. Is there a design that doesn't need constant patching?**

Flip it around and use an allowlist, a fixed set of commands the agent may run, with everything else refused. A blocklist fails on any command its author didn't think of, which is why yours keeps growing.

Keep your expectations of the allowlist modest, though. For the Claude bash tool, a command check is a tripwire that catches obvious mistakes, and it doesn't enforce a boundary. Real control comes from isolation: run the whole bash session inside a container or a virtual machine. Since the bash tool is client-side, both the check and the isolation are your application's job.